# Administrator note: delivering skills to Claude for Government members

Members who use Claude Desktop in Claude for Government get skills, meaning instructions that Claude loads for matching tasks, from three places. Some ship with Claude Desktop for common document work such as spreadsheets and presentations, and Claude loads those automatically when a task needs them. Some arrive inside plugins that administrators deliver. The rest are created or uploaded by members. An administrator has a hand in the last two.

**Distribution.** To give a skill to the members you manage, upload it in the admin portal. You may upload it alone or inside a plugin, and in both cases members receive it in a plugin. The plugin is therefore what you maintain: update the plugin to change the skill, and remove the plugin to retire it.

**Change requests.** A member who wants a delivered skill changed asks the administrators. Members change their own skills differently: because Claude in Chat can't edit a saved skill itself, they ask it for a new version and apply that.

**Member-made skills.** The **Let members create skills** setting controls whether members can create or upload their own. When you allow it, a member clicks **Add** on the **Plugins > Skills** page and picks **Create a plugin** to write a skill or **Upload plugin** to upload a skill file. Versions earlier than 19.39161.0 label these **Create a skill** and **Upload skill**. A member can also ask Claude, during a task, to save the workflow as a skill.